**Questions and answers: editing someone else's model with the xlsx skill**

*Is the output of `markitdown file.xlsx` enough to plan an edit?*
No. Anthropic's xlsx skill offers that command to Claude for a quick look. It prints a `## SheetName` heading for each sheet and handles `.xlsm` as well, but cell coordinates are absent, so edits should not be planned from it.

*Which tools do the real work?*
Seeing both the formulas and the values of a model takes two `load_workbook` passes. Edits involving formulas or formatting use `openpyxl`, while `pandas`, through `read_excel` and `to_excel`, handles bulk data in or out.

*Where may Claude write?*
Only in the file's designated input cells, which it is told to locate first by their distinct font color, fill or shading. Existing formulas stay untouched, and the file's conventions are matched exactly, overriding the skill's own guidelines.

*What happens to a link to another workbook, such as `='[1]Returns Analysis'!$B$2`?*
LibreOffice, which the skill's `recalc.py` script uses to compute values, cannot evaluate it. The script puts it in `not_computed`, a list that can have entries even when the status is `success` and that also holds functions LibreOffice lacks, such as `_xlfn.XLOOKUP` or `_xlfn.LET`. Listed cells keep what they held, and after an `openpyxl` save that is nothing until Excel opens the file. The skill says to keep the formulas and, for their numbers sooner, to read the original with `data_only=True`.

*Does editing the sheet XML directly need an extra step?*
It does. After such an edit, the `<v>` of each changed formula should be deleted, because a mistake that keeps its value is listed rather than reported as an error.